**One turn of the manual compaction chat loop (Anthropic Python SDK)**

The manual compaction loop in the Claude Cookbook (November 2025), which replaces long chat history with a summary, runs three operations per turn before it checks whether to compact. It appends the user's text to `messages`, calls `client.messages.create` with `max_tokens=2048`, and appends Claude's `response.content` as an assistant message. Here `client` is the configured Anthropic client and `MODEL` holds the model name.

```python
messages.append({"role": "user", "content": user_input})
response = client.messages.create(
    model=MODEL,
    max_tokens=2048,
    messages=messages,
)
messages.append({"role": "assistant", "content": response.content})
```